**Q: My iPhone is set to "Ask each time" for sharing voice recordings, but when I talk to Claude on my Apple Watch I never get the question. Is it sharing my audio without asking?**

No, nothing is being shared. For voice conversations with Claude on Apple Watch, the recording-sharing choice you made on your iPhone is the one that applies. When that choice is "Ask each time," the watch doesn't show the question, so no recording is shared with Anthropic. Any recording is typically deleted within two days.

Sharing voice recordings is an optional choice on Free, Pro, Max, and Ultra plans, and its purpose is to help improve voice mode and dictation.